**Q: When Claude Code hands me a plan that's a bit off, I figure I should accept it and fix the problems once the code is there. Isn't that faster?**

It's better to fix it at the plan stage. In Claude Code's plan mode, where Claude explores the project without editing files, the moment it presents a plan is the best place to course-correct, because no code has been written yet. Read the plan and check it against your own criteria. Where it falls short, ask Claude to revise those specific areas, and approve only when the plan looks good.